**Q: Surely the simplest protection for a no-auth MCP server is to block everything except Anthropic's IP ranges. Claude users would all still get through, right?**

No, many wouldn't. Those ranges (`160.79.104.0/21`, `153.61.216.0/21` and `2607:6bc0::/48`) carry claude.ai traffic, while Claude Desktop, Claude Code and other MCP hosts connect directly from the user's machine. Blocking everything outside the ranges locks out Desktop, Claude Code and every other MCP host. The abuse-protection reference in the `build-mcp-app` skill of Anthropic's `mcp-server-dev` plugin therefore calls hard-allowlisting a product decision. It advises using the CIDR ranges to tier rate limits, not to gate access, unless serving claude.ai only is an explicit goal.